After asking a chatbot for ideas on a product launch, a marketing manager gets a useful reply. Then he spends the afternoon copying it into slides, reformatting a spreadsheet and drafting the email himself. He asks why the assistant stopped at the answer.

Anthropic's Claude Cowork product guide describes this gap. It says most AI tools are conversational: the user asks a question in a chat window and gets an answer back, while turning that answer into a deck, a doc, a spreadsheet or a sent email remains the user's job. The guide sets Claude Cowork apart by calling it "built for the work, not just the answer." Claude Cowork is a version of Claude that reads and writes files on the user's computer, uses connected work apps, and runs multi-step tasks, so it can take on the steps that came after the manager's chat reply.